Claude Desktop version 19.28495.1 is the earliest release that supports file transfers with managed Model Context Protocol (MCP) servers, and later versions support them too. The feature, announced by Anthropic on December 16, 2026 for Claude Desktop on third-party (3P), lets Claude send a session's files to the http servers in `managedMcpServers` and save the files they send back, except in SSH and WSL sessions.